Archiving is a one-way action for every resource in Claude Managed Agents: there is no unarchive. An archived agent, environment, session, vault or credential becomes read-only, and an archived memory store has its writes blocked. Because of that permanence, `.archive()` is unsafe as a cleanup step on a session or on a production agent, environment, vault or memory store. Archiving or deleting should happen only when the user explicitly asks for it.